**Q:** My Claude Tag sync nulls every setting that isn't in our repo. One channel with a stored reply mode returns `400`. Isn't `null` always the way to reset something?

**A:** Usually, but the reply mode is an exception. This setting, which controls how Claude takes part in a Slack channel, can't be cleared, and a request that clears a stored reply mode returns `400`.

Change your sync so that it sends the reply mode only when your configuration declares one and otherwise leaves it out of the request. A setting that's left out keeps its value. Fix this before rerunning, because the Claude Tag API (beta, Claude Enterprise organizations only) stores none of a request's settings when it rejects one of them.